Some agencies on Claude for Government keep devices on an older Claude Desktop release. Members on those devices may be unable to use a newer model, since it can require a more recent version of the app. For that reason, an administrator should leave the models these members currently rely on in their seat tier's **Allowed models**, the list that determines what each member's model picker offers.